**What is LatchBio in the Claude marketplace? I came across the name and can't tell what it's for.**

LatchBio is a listing in the plugins section of the Claude marketplace, and its tagline reads "Analyze data and launch bioinformatics workflows." What it supplies is the Latch MCP, an integration that connects Latch to Claude. Once that connection exists, Claude can work with Latch through a set of tools, such as `list_files` and `launch_workflow`. The two names play different roles: LatchBio is the name of the marketplace entry, while the Latch MCP is the connection that the entry describes. The listing page carries an "Add to Claude" link.